**What is the Fireflies connector in the Claude marketplace?**

Fireflies is a connector listed in the Claude marketplace that links Claude to a user's Fireflies meetings. Its listing sums up the purpose in one line: "Search, summarize and act on your Fireflies meetings, and send Fred, the Fireflies AI assistant, to work across every call." That covers two kinds of use. Claude can work with meetings directly by searching them, summarizing them and acting on them. It can also pass a larger job to Fred, the AI assistant from Fireflies, which comes with the connector and works across many calls.